A garden-planning app asks Claude Sonnet 4.6 to work out planting schedules, and its developer wants to stop hand-picking a token count for the model's reasoning. The current Python call passes `thinking={"type": "enabled", "budget_tokens": 10000}`, which is extended thinking, deprecated on this model.

Adaptive thinking fits the goal, since an effort level controls the depth in place of a budget. The Messages API change takes three edits: drop `budget_tokens`, change `thinking.type` to `"adaptive"`, and add `output_config.effort`.

```python
client = anthropic.Anthropic()

prompt = "I have three raised beds. When should I sow peas, carrots and squash?"

response = client.messages.create(
    model="claude-sonnet-4-6",
    max_tokens=16000,
    thinking={"type": "adaptive"},
    output_config={"effort": "high"},
    messages=[{"role": "user", "content": prompt}],
)
```

Effort goes in `output_config`, a separate argument from `thinking`. The model, `max_tokens` and messages are unchanged in this edit. The first request afterward misses the prompt cache, and the right effort level comes from the developer's own evaluations.